`/mnt/memory/user-preferences/` can belong to only one session at a time on a given filesystem, which limits self-hosted Claude Managed Agents sessions (beta) that attach the same "User Preferences" memory store. Concurrent use needs a separate filesystem per session. Extra machines aren't required, because many isolated sandboxes fit on one host. The way to get that separation automatically is to run one sandbox per session.